**Q: I've been using explanatory-output-style for a while and I like the little explanations it gives. If I move to learning-output-style, I assume I lose those and only get the hands-on exercises?**

No, you keep them. Anthropic's learning-output-style plugin incorporates all functionality of the explanatory-output-style plugin, and that is exactly how it differs from the original, unshipped Learning output style. The result provides both interactive learning, where Claude is instructed to ask you to write meaningful code yourself, and educational insights about implementation choices. According to the plugin's README, someone who previously used explanatory-output-style gets all of that functionality plus the interactive learning features.